Kenji holds an Admin API key with the `read:connectors` scope for his own Claude Enterprise organization. Curious about a sister company's demand for a connector, he puts that company's ID into `organization_id` and receives a 404.

That is the expected answer from List Connector Request Requesters, the beta Connectors API endpoint that lists members who asked for a directory connector. Reading a different organization is reserved for a `read:compliance_org_data` or `read:org_audit` key created for all of a parent organization's linked organizations. Any other key, Kenji's included, may pass only its own organization's ID in `organization_id`, and naming another organization returns 404.

One more rule applies to this parameter: although it is otherwise optional, a key that has no organization of its own must pass `organization_id` on every call. All requests also need `anthropic-beta: ce-connectors-2026-09-16`, and organizations with HIPAA readiness enabled are excluded from the Connectors API.